# How to create and later remove an RBAC Group with the Anthropic Terraform provider

The Anthropic Terraform provider, published as `anthropics/anthropic`, includes a resource called `anthropic_rbac_group` that manages an RBAC (role-based access control) Group as code. The provider is in public beta, and Anthropic warns that breaking changes may require updates to your configuration.

**Step 1: Install the provider.** `terraform init` installs it from the Terraform Registry for any configuration that uses `source = "anthropics/anthropic"`. That is the only official source address.

**Step 2: Declare the group.** One argument is required: `name`, a String that holds the name of the RBAC Group. The smallest configuration looks like this, with "Engineering" as a sample name:

```terraform
resource "anthropic_rbac_group" "example_rbac_group" {
  name = "Engineering"
}
```

Uniqueness is not enforced on `name`, so two groups can carry the same name.

**Step 3: Turn protection off before removing the group.** The block above omits the resource's one optional argument, the Boolean `deletion_protection`, which therefore takes its default of `true`. While it is `true`, Terraform refuses to destroy or replace the RBAC group, and either action deletes the group. Edit the block as follows and apply this change on its own:

```terraform
resource "anthropic_rbac_group" "example_rbac_group" {
  name                = "Engineering"
  deletion_protection = false
}
```

**Step 4: Destroy or replace the group.** This comes only after the change to `false` has been applied. The order matters, because the setting must be applied first.